**Analytics rows: `group`, `usage`, and `cost`**

Rows are what `data` holds in Claude's beta Usage and Cost Analytics API. They are ranked by `order_by`, and each has its own `starting_at` and `ending_at`, with dimensions under `group` and metrics under `usage` or `cost`. A combination with no usage or cost gets no row. `limit` sets rows per page, from 1 to 1,000 with a default of 20. In the legacy Usage and Cost API, `data` instead listed time buckets oldest first, empty ones included, each containing a `results` list, and `limit` counted buckets.